Counting failed requests overstates the damage from a history edit on Claude API models with preserved thinking, such as Opus 5.5 and later, because one stale `thinking` block fails again on every later request that replays it. The starting measurement therefore counts conversations. It asks what share of them break, at which turn the first break falls (median and range), and how much of the measured slice replayed thinking at all. Those three answers make up the baseline of a preserved-thinking migration.